When a Claude Managed Agents session is charged at premium rates instead of the model's standard token prices, one cause to check is the agent's speed configuration. An agent whose `model.speed` has the value `"fast"` is billed under fast mode premium pricing. A cost estimate built only from the standard per-model rates would leave that premium out. This rule is part of Anthropic's own Managed Agents pricing, which doesn't govern sessions on Amazon Bedrock because AWS bills those.